`prefix_mismatch_behavior` unset makes a single Claude API result a poor predictor. One request that passes without the preserved-thinking 400 (the error for history changed before a replayed thinking block) promises nothing about later requests, including ones moved to a new organization or cloud account. On models other than Claude Opus 5.6, Claude Sonnet 5.6, Claude Fable 5.2, Claude Mythos 5.2 and Claude Mythos 5.1, such a request might or might not be rejected. Fix the history edits or set the field explicitly.